**Q: Did Bubble's users like the AI editing better after the move to Claude? Numbers, please.**

A: Yes. Bubble's Claude case study reports that user satisfaction with AI-driven edit requests increased by approximately 30% after the no-code platform switched to Claude, measured against its previous model provider. Positive feedback rates climbed from roughly 70% to 90%. These figures concern Bubble's AI editing agent, the Claude-powered assistant that modifies apps from a chat window inside the Bubble editor. The case study names two contributors to the gain: latency improvements, meaning quicker responses, and better quality in the components and user interfaces that the agent generated.